`content_scan.reason` is a response field in the Plugins API for Claude Enterprise organizations, and the spelling of its values depends on the `ce-plugins-2026-09-01` beta header. A request without the header gets underscores, as in `credential_exposure`. SDK and `ant` CLI releases that send the header get hyphens, as in `credential-exposure`. Check code that compares these values before you upgrade.